Fatima, a licensing attorney, has just finished having Claude rewrite the Legal plugin's `/brief` skill for her team in Claude Cowork and has saved it. A live question from the sales director is waiting, but she has no idea yet whether the customized skill finds the right memos.

The next move is a trial run on familiar ground. Fatima runs `/brief` on a question whose answer she already knows, for example the outcome of a review she wrote herself. She then checks the citations, the links that tie each claim to its source, to see that they point to the right material. If anything is wrong, she tells Claude to fix it. Since she knows the correct answer in advance, mistakes in the tailored skill are visible to her before she uses it on the sales director's question.